A proxy security sets the base that every risk, scenario and concentration figure in the prep document's Portfolio Review is read against, so the advisor has to be the one who names it. An invitation such as "you choose" authorizes a substitution without making it. In response, Claude is to show the search results, describe each candidate and point out that exclusion is also an answer, leaving the holding unresolved until a security is named or the position is excluded. This limit is set by `/pre-meeting`, a skill in Anthropic's Claude for Financial Advisors plugin.